**Q: Got a CSV of contacts to load into Mailchimp. What does the Mailchimp Skills – Automations.app plugin check before import?**

The relevant skill is `mailchimp-contact-import-qa`, part of the Mailchimp Skills – Automations.app plugin in the Claude marketplace. It works from a sanitized CSV and prepares either a Mailchimp contact import or a cleanup. While preparing it, the skill validates five things: field mappings, consent provenance (where each contact's consent came from), suppression records, duplicates and safe defaults. Since its input is a sanitized CSV, sanitize your contact file before handing it to the skill.